Analytics for a webinar-registration page count every bounced Claude login as "user refused", and the product team starts rewriting the pitch to win those people over. The label comes from the callback handler, which sees `access_denied` on the redirect.

In signing in with Claude, a Beta Service whose behavior can change, `access_denied` on the redirect covers two cases: the person declined the request, or the person can't approve it. The "refused" count may therefore include people who never had the choice.

The handler should explain that the sign-in didn't complete, without assuming that the person declined, and offer another way to log in. A suitable message is "Signing in with Claude didn't finish. Choose another login method to register." The analytics event deserves an equally neutral name.